**Requests for one customer suddenly fail and their profile says Unlinked**

An engineer notices that calls billed to a single customer have begun failing, and the User profiles page marks that customer **Unlinked**. The customer's Linked billing connection (Claude Platform beta) has ended; linking them again needs no new profile. Refusals usually begin about 10 seconds or less after the ending, as long as the app wasn't deleted and no replacement connection exists. Error handling should cover `401 authentication_error`, which is possible when the ended connection's access token is sent, alongside the usual refusal, `user_profile_billing_not_authorized`.